**Keeping prior reasoning available across turns for a reseller's customer**

To keep a conversation's earlier thinking blocks in play on the Claude API, hold the end-customer attribution steady from the first turn to the last. Picture a gateway that sends a customer's ID on turns one and two but omits it on turn three. The API can discard the thinking blocks from before the change, handling them like blocks from another account, and the model (for example `claude-opus-5-6`) answers without them. Swapping in another ID has the same effect. The rule covers switches to or from a `passthrough` user profile ID, used for companies buying API access from you.